# Code review: switching a Claude Code command plugin to link mode

A pull request adds `mode` to this entry in a Claude Code `marketplace.json`:

```json
{
  "name": "formatter",
  "source": {
    "source": "command",
    "command": "my-tool claude-plugin-path",
    "timeout": 120,
    "mode": "link"
  }
}
```

The command prints a plugin directory's path. According to the description, `my-tool` renders into a scratch folder, wipes it afterward, and symlinks `skills/` to a shared folder elsewhere on disk.

**Comment 1: what this line changes.** `mode` selects between copying the printed directory and using it in place. Without the field the entry used the default, `copy`, where Claude Code copies the directory into the plugin cache, takes the version from a hash of the copied files, and treats a re-run with identical files as up to date.

**Comment 2: the cleanup step.** Wiping the folder was safe in copy mode, which lets a tool delete or rewrite the directory after the command exits. With `link`, Claude Code follows the links at each startup, so the folder must stay put while the plugin is installed.

**Comment 3: the symlink.** `skills/` is a top-level entry pointing outside the printed directory. A link-mode install fails on that.

**Comment 4: dependencies.** Link mode skips the Node.js package dependency install. The rendered folder needs `node_modules` with the plugin's packages already in it.

**Comment 5: where people work.** Anyone who starts a session in the rendered folder or one of its subdirectories won't get the plugin in that session. Windows users can't install it at all in link mode.

**Verdict:** changes requested. Either fix these points or remove the `mode` line and stay on `copy`.